**Q: If the park service starts refusing the key mid-conversation, how does the road trip planner's agent cope?**

The README for the quickstart (`managed-agents/roadtrip-planner` in anthropics/claude-quickstarts) describes this case. You provoke it by turning off header injection on the National Park Service (NPS) vault credential, so the placeholder goes out in place of the real key, and then asking "is anything closed at the park right now".

The 4xx lands in the tool rail. By the README's account, the planner agent, whose configured model is `claude-sonnet-5`, shows the status and body of the response and retries the documented header location once. It then says plainly that NPS is rejecting its key, while it keeps planning with the weather API.